Does a higher Claude tier always cost more per run than the tier beneath it? One program's measurements say no. Relative to a single draw of the mid tier at medium effort, the top tier at low effort came in near 1.5× once and near 0.8× once, solving more cases on both draws. The mid-tier configuration also missed the quality floor, which means a sweep from the bottom would still have moved up, so no blind-spot miss was actually witnessed. The finding is billing overlap between adjacent tiers.